**Postmortem question: when did `claude-opus-4-1-20250805` stop working?**

*A monthly report job on the Claude API began failing in August 2026 and nobody noticed for weeks. I need the timeline and the fix.*

The job broke because Claude Opus 4.1 was retired on the Claude API on August 5, 2026. Anthropic had deprecated it two months earlier, on June 5, 2026, when it notified developers using the model. For a retired model, the Messages API returns a 404 `not_found_error`, so look for that error in the job's logs. To fix the job, switch to `claude-opus-4-8`, the recommended replacement, and test the reports on it. To find other stale IDs, export the CSV from the Usage page in Claude Console, which breaks down usage by API key and model.